**Q: I saw "report-pack" in a list of Claude skills for small businesses. What is it?**

report-pack is one of the skills in Anthropic's Small Business plugin, which lives in the anthropics/knowledge-work-plugins repository on GitHub. The skill's instructions are in `small-business/skills/report-pack/SKILL.md`. Its job is to deliver a business owner's custom recurring report pack, meaning the set of numbers the owner wants to see regularly, on a set cadence. The owner defines the pack once, and after that it arrives on schedule without the owner being asked again. The plugin's README notes that it does not provide financial, tax, legal, or HR advice, and that the owner should review its outputs before use.